**The visual token limit as a separate resize trigger in Claude**

Claude's visual token limit caps an image's cost, `⌈width / 28⌉ × ⌈height / 28⌉`, and is checked independently of the edge limit, the maximum length of either side. An image can pass the edge check and still be shrunk. On the standard resolution tier, where the caps are 1,568 px and 1,568 tokens, an A4 page scanned at 130 DPI measures 1075×1520 px and costs 39 × 55 = 2,145 tokens, so it is resized to 924×1307. Forgetting this second check is the most common cause of misaligned coordinates.